Scribe MCP, listed in the Claude marketplace as a way to connect Scribe to Claude, offers three tools with "activity" in their names:

- `search_my_activity`
- `read_activity_steps`
- `create_scribe_from_activity`

They appear in the same tool list as Scribe MCP's document, team and feedback tools.